**Before I commit to skills in Claude Managed Agents: release status, where it runs, what happens to session data?**

The feature is in beta, under the beta header `managed-agents-2026-04-01`. It is offered, as a beta in each case, on four platforms: the Claude API, Amazon Bedrock, Claude Platform on AWS, and Claude Models on Google Cloud (Anthropic managed).

On data, sessions are stateful resources, and their transcripts persist until you delete them. The feature is not eligible for zero data retention (ZDR). One exception exists: self-hosted Managed Agents under Legacy ZDR. Note also that Amazon Bedrock delivers skills differently, giving them to agents from folders without the Skills API or a GitHub repository.